A cache read in Claude API prompt caching is the reuse of already cached prompt content by a later request. Its price differs by model, so no single discount figure holds for all Claude models. Requests after the first are cheaper for the cached portion, but the size of that saving depends on which model the request names in its `model` parameter.